An engineering manager looked for her main service repository in the read-only list of a Claude Tag Bundle, did not find it, and concluded that Claude had no grant for it. The beta Get Bundle Repositories endpoint of the Claude API (`GET /v1/organizations/claude_tag/bundles/{bundle_id}/repositories`) splits its answer by access level, which can explain what she saw. `repositories` holds the GitHub repositories where the Bundle gives Claude write access. `read_only_repositories` holds those where it gives read-only access.

A repository with write access is listed only in `repositories` and is never repeated in the other array. To find out whether a repository is granted at all, she has to look at both arrays; to find out whether Claude may write there, `repositories` is the one to read.